**Session creation fails once a budget is included**

A create request that includes a cap and comes back as a 400 saying no list price is available points to an unpriceable model somewhere in the setup. In Claude Managed Agents (beta), look in three places: the model of the session's own agent, the models of agents under `predefined_agents` in `subagents` or `workflows`, and the model of the advisor in the multiagent configuration. One unpriced model among them is enough, because a session budget cannot follow spending that has no price.